A code review bot starts its session and finds that the project it should inspect isn't in the sandbox. The team recently switched to a sandbox image that they build themselves.

In self-hosted Claude Managed Agents, the first place to look is the session's events. A failed clone produces a `session.error` event that names the cause, and fixing that cause is the remedy.

No such event points this team toward its custom image. The script `cma-with-repositories` is what clones the session's repositories. An image that you build yourself should run it before the worker, which is the process that runs tools such as `bash`. The team checks that the image runs the script, and that it does so ahead of the worker.